A form generator for a beekeeping supplier's back office needs to know which inputs to mark mandatory on its agent setup screen, and where a shop-wide rule ends and an exception begins.

For the built-in tools of Claude Managed Agents, only `"type": "agent_toolset_20260401"` is required. Settings then come at two optional levels. `default_config` applies to all tools, and the `configs` array overrides it for individual tools. Each level accepts `enabled`, a boolean, and `permission_policy`, the rule for whether calls run, wait for approval or are evaluated by the server.

```json
{
  "type": "agent_toolset_20260401",
  "default_config": { "enabled": true, "permission_policy": { "type": "auto" } },
  "configs": [
    { "name": "write", "enabled": true, "permission_policy": { "type": "always_ask" } }
  ]
}
```

The form can offer one global row and optional per-tool rows. Submitting the type alone enables all eight tools, the two web tools included.